Update Service Account is the Claude API endpoint for modifying an existing service account, which is a named non-human identity within an organization. It uses the `POST` method, and its one path parameter, `service_account_id`, is a string holding the ID of the account to update:

```
POST /v1/organizations/service_accounts/{service_account_id}
```

Calls need an OAuth access token with the `org:admin` scope; an Admin API key is not accepted.